After a podcast-editing assistant finishes its show notes, the developer assumes the conversation behind them is gone. Weeks later the full exchange is still there.

That is expected in Claude Managed Agents (beta). A session is a stateful resource: its transcript remains until you delete it, and finishing the task does not erase it. Session history sits on Anthropic's servers, so the way to clear old show-note runs is to delete those sessions.

Managed Agents is also not eligible for zero data retention (ZDR). There is one exception, which is self-hosted Managed Agents under Legacy ZDR. A deployment outside that exception should not be described as ZDR-eligible, and the developer should decide when each finished session gets deleted.